To operate a Teable project from Claude through the `teable` command-line tool, a user needs an environment where shell commands can be run. Given that environment, the parts of a project that can be handled this way are its tables, fields, views and records, along with SQL queries, automations, headless routines and apps. The component of the Teable plugin for Claude that does this is called teable-assistant-ops.